Hannah bumped a dependency in her company's customer onboarding service, and the C# code that matched Anthropic's records to her own customer IDs stopped working. Three fields that it relied on were gone.

Version 13.18.0 of the Anthropic C# SDK, released on 2026-12-07, removed them from the beta user profiles resource. The removed fields were `trust_grants` (together with its type), `external_id` and `external_user_onboarded_at`. Each has a replacement:

- For `trust_grants`, use `programs`.
- For `external_id`, use `external_user_details.reference_id`.
- For `external_user_onboarded_at`, use `external_user_details.onboarded_at`.

Hannah's ID matching therefore moves to `reference_id`, nested under `external_user_details`, and her onboarding date comes from `onboarded_at` in the same object. Any code that names the type of `trust_grants` has to go as well, since the type was removed with the field.